A configuration file that stores one model string per cloud provider needs just one special case for Anthropic's verification-only version of Claude Fable 5.2. On Amazon Bedrock (bedrock-runtime), the entry is `global.anthropic.claude-mythos-5-2`. Everywhere else, meaning Microsoft Foundry, both the Google managed and the Anthropic managed forms of Claude Models on Google Cloud, and the Claude API, the shorter `claude-mythos-5-2` is correct. Both strings identify Claude Mythos 5.2.